**Migration from standalone Claude Design ran. Can't preview the sections of my design system in Claude. What's missing?**

Every design system migrated from claude.ai/design into Claude has one step remaining, and it belongs to the owner of that design system. The owner opens it, selects Finish the migration and sends the request to Claude. If a message says the request was copied, the owner pastes it into a conversation with Claude and sends it there. Claude then reorganizes the files so that each section can be previewed and edited on the design system's page. Before that step is done, you can still ask Claude to make changes. Design systems are a beta feature on Pro, Max, Ultra, Team and Enterprise plans.